Two branches of a car-rental company run similar nightly fleet-summary agents, one on the Claude API and one on Claude Platform on AWS. Both broke after a model was retired, but the symptoms don't match: one job stopped, and the other fails every night.

Each job is a scheduled deployment in Claude Managed Agents (beta, header `managed-agents-2026-04-01`). A retired model breaks the deployment if it is used by the deployment's agent version, by its advisor, or by an agent that it lists. The next scheduled trigger fails, records a run with `error.type: "unknown_error"` and pauses the deployment, which is what the Claude API branch saw.

Claude Platform on AWS differs. The deployment stays active there, and every scheduled trigger records a `session_creation_rejected_error` run. That continues until the developer updates the agent and moves the deployment to the agent's latest version by passing the same agent ID again in `agent`.